SEP-2575 (created 2025-06-18, Final) names two practical benefits of giving the Model Context Protocol (MCP) the same stateless behavior on its STDIO and HTTP transports. Developers can switch a service from one transport to the other without significant changes to how their application behaves, and proxying between transports becomes easier to do correctly. The proposal warns that the alternative is continued feature gaps and division between implementations, leading to confusion and incompatibility. As a Final proposal it is preserved historically; the current MCP specification defines what implementations must do.